Calculating savings for a change that cannot be deployed produces a useless number. The risk arises when a team runs Claude on Bedrock, Vertex, Foundry, Claude Platform on AWS, or Claude Models on Google Cloud (Anthropic managed), since a cost-cutting feature of the first-party Claude API may be absent there. The analyst therefore checks each candidate against the team's platform first and removes the unsupported ones ahead of sizing. Those candidates still appear in the report, in the list called "skipped", each with a note on why it is unavailable.